**Same project, different first impressions**

Two freelancers share a client project. Neither passes a flag or sets `permissions.defaultMode`, yet Claude Code asks Hana before most edits while Ben's sessions mostly proceed without prompts.

The difference can come from the built-in starting permission mode, which varies by version. For sessions in a terminal or through the VS Code extension, it is `auto` with Claude Code v2.1.283 or later, meaning a classifier model reviews actions. On earlier versions it is `auto` only on Pro, Max, Ultra or Team plans, in sessions that fetch feature flags, and `default` (Manual mode) otherwise.

Hana can update to v2.1.283 or later, or run `claude --permission-mode auto`. Other rules take priority and give `default`: `disableAutoMode` set to `"disable"`, `claude -p` or Agent SDK runs, and eligible sessions under the HIPAA configuration on v2.1.285 through v2.1.325.